When an integration needs to add playlists to a particular channel in the Zoom Video Management API, it calls `AddChannelPlaylists` with POST. Seeing which playlists the channel has is `ListChannelPlaylists`, a GET, and deleting channel playlists is `DeleteChannelPlaylists`, a DELETE. The endpoint inventory in the partner-built Zoom plugin for Claude shows all three on the path `/video_management/channels/{channelId}/playlists`.